`two_step_verification_method_added` and `two_step_verification_method_removed` are activity types returned by `GET /v1/compliance/activities` in Anthropic's Compliance API. The first records that a two-step verification method was added to a user's account, and the second records that one was removed. Both carry the same three required fields:

- `method_id`: the tagged ID of the method, such as "tsvm_..."
- `method_type`: the kind of method
- `user_id`: the tagged ID of the user whose method changed, such as "user_01HX..."